To save time, a moving company's developer launched three uploads in parallel, each carrying a different candidate build of the same quote-estimating plugin. One went through, and the others returned `409` with no `error_code`.

Nothing in that response points to a fault in the files. The Plugins API for Claude Enterprise organizations allows one upload or served-version change in progress on a plugin at a time. `POST /v1/organizations/plugins/{plugin_id}/versions` returns a `409` without an `error_code` when another upload to that plugin is still running, or when someone is changing which version members are served. The remedy is to retry shortly, and sending the three builds one after another keeps them from colliding with each other.

The script should read `error_code` before it retries. A `409` carrying `skill_name_taken` has a different cause, a skill name clash with an organization skill, and it requires renaming or removing a skill.